# Code review: auto-opening an MCP App in Claude's side panel

The pull request changes an MCP App so that its view (the rendered UI in Claude, on the web or in Claude Desktop) opens in the side panel without a click.

**Server change: approved.** The read callback passed to the MCP Apps SDK's `registerAppResource()` now returns this item in `contents`:

```json
{
  "uri": "ui://example/home",
  "mimeType": "text/html;profile=mcp-app",
  "text": "<!DOCTYPE html>...",
  "_meta": { "ui": { "preferredDisplayMode": "fullscreen" } }
}
```

The placement is right: the field belongs in `_meta.ui` on the content item of the `ui://` resource in the `resources/read` result. Please add a comment that it is an extension, absent from the MCP Apps specification and the SDK's types. Other hosts may ignore it, and its location can change.

**View change (TypeScript): changes requested.** The script lays out only once:

```ts
function layOut() {
  const context = app.getHostContext();
  const size = context?.containerDimensions;
  const canExpand = context?.availableDisplayModes?.includes("fullscreen") ?? false;
  expandButton.hidden = !canExpand || context?.displayMode === "fullscreen";
  document.body.classList.toggle("compact", !!size && "width" in size && size.width < 600);
}

await app.connect();
layOut();
```

The function itself is good. It shows the expand button only where Claude offers `fullscreen` and the view isn't already there, and it switches to a compact layout under 600 pixels. The mode and size change when the view moves, though, so register the function before connecting:

```ts
app.addEventListener("hostcontextchanged", layOut);
```

That call requires `@modelcontextprotocol/ext-apps` 1.4.0 or later, so confirm the dependency version.

**Before merging.** In an organization that has the side panel (not every organization or conversation does), begin a new conversation and ask Claude to open the app. Confirm that the view appears in the side panel with a `displayMode` of `fullscreen`.